Sam's test script starts a temporary database and removes it in a handler that runs when the script is asked to terminate. He often has Claude Code run the script in a background session, and he has been deleting leftover databases by hand after stopping sessions midway.

An improvement to background-session teardown addresses this. Claude Code 2.1.160 (June 2, 2026) began sending SIGTERM to running shell subprocesses before SIGKILL, so that cleanup handlers run. SIGTERM asks a process to terminate and can be handled, while SIGKILL ends it outright. The improvement covers `claude rm`, `claude stop` and the idle reap, which is the teardown of an idle background session.

Sam updates to 2.1.160 or later and makes sure that his cleanup handler responds to SIGTERM, the signal that arrives first.